**Q: I'm new to this. I have my Claude API key, but where does it go when I follow the LlamaIndex ReAct agent example? I don't see it passed into the model object.**

It goes into an environment variable named `ANTHROPIC_API_KEY`. The Claude Cookbook's LlamaIndex ReAct agent tutorial (March 2024) sets that variable from Python during setup, before it creates the LLM:

```python
import os

os.environ["ANTHROPIC_API_KEY"] = "YOUR Claude API KEY"
```

Replace the placeholder string with your own key. That is why you don't see a key argument later on: the tutorial creates the Claude LLM with only a model name, `llm = Anthropic(model="claude-opus-5-5")`, where `Anthropic` is imported from `llama_index.llms.anthropic`.